# Decision Guide: Choosing an Investment Connector in Claude for Financial Advisors

Anthropic's Claude for Financial Advisors includes connectors, links that let Claude access asset managers and data providers. The question an advisor is asking indicates which connector fits.

**What would it cost in taxes to move this client into a new portfolio?** J.P. Morgan Asset Management (55ip) extends tax transition technology to Claude, which lets advisors evaluate the tax impact of moving a client's holdings.

**What is happening at the companies my client owns?** FactSet is intended for researching the companies and securities in a client's portfolio. Its multi-asset class content includes funds and ETFs, news, company fundamentals, analyst estimates and market data.

**Is there a rebalancing opportunity?** MSCI supplies its proprietary data and analytics so that wealth firms can evaluate rebalancing opportunities, monitor performance and assess investment options across public and private markets.

**What are the details of a particular fund or share class?** Franklin Templeton provides publicly approved fund and share-class information, covering performance, fees, NAV (net asset value), holdings, distributions and fund documents. Its published market and investment insights come with it.

**Where can I find model portfolios and construction expertise?** BlackRock brings its portfolio construction expertise, model portfolios and institutional analytics into Claude through Advisor Center.

**How do I get portfolio data under governed access?** Addepar gives advisors governed access to portfolio data, analytics and workflows, for both public and private markets.

**Which connector touches how the practice is run as well as portfolios?** The Invesco for Advisors connector delivers practice management insights together with portfolio intelligence.